**One version header and one optional key header for artifact metadata requests**

A request for an artifact version's metadata in the Claude API carries a version string in a header, and it may also carry a key header that can be left off. On the compliance endpoint `GET /v1/compliance/apps/artifacts/{artifact_version_id}`, the version string goes in `anthropic-version` (a value such as `2026-10-21`), while the header marked optional is `x-api-key`.